Hana supports a Google Cloud estate for a logistics firm. A colleague suggests letting Claude sessions use a Google service that executes commands for whoever calls it, since that would be quicker than allowing individual APIs.

Her sessions reach Google Cloud through Claude Code's self-hosted Agent Proxy, using an entry with `identity: gcp_access_token`. Calls through that entry run as the proxy's own cloud identity, so here the caller is the proxy. Services that run commands as the caller, such as `cloudcli.googleapis.com` and `geminicloudassist.googleapis.com`, must stay out of the entry's `allowed_hosts`, the list of hosts it may reach. The same rule covers `aws_credentials` entries.

Hana's proxy has `SELF_HOSTED_AGENT_PROXY_BLOCK_DANGEROUS_CLOUD_CALLS` set, which adds best-effort blocks on dangerous calls. The rule applies whether or not that environment variable is set, so she turns down the suggestion and leaves both hosts unlisted.